**Reviewing graded examples before fixing a rubric**

Before the grading rubric for a Claude application's eval becomes final, the person relying on the eval should look at sample outputs alongside the grades they received. The review matters when a language model assigns the grades, since its scores may track surface features, and outputs can game it. Model-based grading is handy and generally sensible, which makes the review tempting to skip. Skipping it is the failure mode called over-trusting a model judge.